The search skill in Anthropic's enterprise-search plugin tells Claude, "For time-sensitive queries, prioritize recency in ranking". Ranking is the step in which results gathered from the connected tools are put in order, using relevance, freshness, authority and completeness as factors. The recency note carries a condition: it applies when the query is time-sensitive, and in that case more recent results are favored.